A developer who installed Claude Code through Homebrew's `claude-code` cask, or with the apt, dnf, or apk commands from Claude Code's docs, gets releases about a week after they reach `latest`. That lag matters when a Claude Desktop third-party (3P) organization manages Claude Code from the Enterprise Admin Console, which needs at least version 2.1.336. Such a developer should move to `latest` if the required version hasn't arrived yet on their channel. All of those install methods use the release channel named `stable`.